A bowling-alley chain exports its lane-management logins to CSV so that a script can hand them to Claude. In one row the columns slipped, leaving the user blank, and in another a 700-byte passphrase landed in the user column.

Both rows fail in the Claude Tag API (beta, Claude Enterprise organizations only). A username-and-password login is a `basic` credential in a Claude Tag Bundle, with `username` and `password` in `auth`. `username` must be 1–512 bytes, so it can't be empty, while `password` can be up to 8,192 bytes. A request outside these limits returns `400` with no error code, and a refused add request stores nothing.

The 700-byte passphrase fits once it's moved to `password`. Before sending, the script should flag any row whose `username` is blank or longer than 512 bytes.